**Decision guide: approvals and file protection in Claude Code 2.1.94 to 2.1.98**

**If you use Accept Edits mode and prefix your commands.** Versions 2.1.97 and 2.1.98 of Claude Code improved this mode so that it auto-approves filesystem commands prefixed with safe environment variables or process wrappers. The changelog gives two examples:

```bash
LANG=C rm foo
timeout 5 mkdir out
```

The first has an environment variable in front of the command, and the second has a process wrapper.

**If you use auto mode or bypass-permissions mode with the sandbox.** From version 2.1.97, both modes auto-approve sandbox network access prompts. The change names those two modes only.

**If your files are read-only under Perforce.** Set `CLAUDE_CODE_PERFORCE_MODE`, an environment variable added in 2.1.98. With it set, the Edit, Write and NotebookEdit tools fail when they meet a read-only file and show a `p4 edit` hint, where the file would otherwise be silently overwritten.

**If you depend on permission rules in VS Code.** Watch for the warning banner that version 2.1.94 added to the VS Code integration. It appears when `settings.json` files fail to parse, and its purpose is to tell users that their permission rules are not being applied.

**If the session you need began in another worktree.** Use `--resume`. As of 2.1.94 it resumes sessions from other worktrees of the same repository directly, instead of printing a `cd` command.